When a pull request already exists and you want Claude to keep following up on it from your Claude Code session, the command to type is `/steward`. That follow-up is called a watch. If the change has no pull request yet, `/ship` is the command that fits, since opening one is its job, while `/steward` acts on one that is open.